**Q: I assumed that running `/pdf-viewer:sign` gives my PDF a proper certified digital signature. Am I right?**

No. The `/pdf-viewer:sign` command in the PDF Viewer plugin, from Anthropic's anthropics/knowledge-work-plugins repository, places only an image of your signature on the page. Its own disclaimer says the result is not a certified or cryptographic digital signature. What you get is a picture of your signature or initials, added to the PDF as an image annotation. The disclaimer also gives direct advice for the case you may have in mind: "For legally binding e-signatures, use a dedicated signing service."